**If I add a custom telemetry collector for Claude for M365, does Anthropic keep getting a full copy of the spans too?**

No. After the add-in has loaded your custom OpenTelemetry collector's settings, its spans go to that collector alone. Anything that does reach Anthropic's own collector is always passed through an allowlist filter that strips sensitive attributes. For a collector set in the Claude admin console, two windows use Anthropic's filtered path instead of yours. The first covers traces and diagnostic logs sent before the collector's settings have loaded. The second begins when a read of those settings fails and lasts until a later read succeeds. Telemetry from those periods will be absent from your collector.